**Mapping an external workload to an Anthropic service account**

Suppose a GitHub Actions deploy job should exchange its token for a 600-second one with `workspace:developer` scope, tied to a service account. Workload identity federation (WIF) expresses this as a rule, created with an `org:admin` OAuth token through the Claude Admin API. In the Python SDK (releases since August 26, 2026), given an existing `issuer` and service account `sa`, the method is `federation.rules.create`:

```python
client.beta.organization.federation.rules.create(
    name="gha-deploy",
    issuer_id=issuer.id,
    target={"type": "service_account", "service_account_id": sa.id},
    workspace_id="wrkspc_...",
    oauth_scope="workspace:developer",
    token_lifetime_seconds=600,
    match={"audience": "https://api.anthropic.com",
           "claims": {"repository_id": "<repo-id>", "repository_owner_id": "<owner-id>",
                      "ref": "refs/heads/main", "event_name": "push"}},
)
```